**sec-default's `allowManagedModsOnly` and `forceHotReloadPrompt`**

Two options of Claude Code's built-in sec-default mod act at `plugin.register`. While managed settings set `allowManagedModsOnly`, a `user`-tier hooks module stays out, whether a person installed it, named it with `--plugin-dir` or keeps it in their mods folder. The plugin continues past the user tier with `provides.modules` emptied, or is refused whole in a dev-mods folder. While they set `forceHotReloadPrompt`, a plugin in a session's dev-mods folder is asked about, with a hooks module or without, unless a person already said yes to that folder there.